`aws-external-anthropic:CallWithBearerToken` is the extra IAM action needed by a principal that authenticates to Claude Platform on AWS with an API key instead of SigV4. It works at the authentication layer, maps to no API route, and does not bind to a workspace ARN. For that reason it is allowed on `"Resource": "*"`, for example in the statement that holds `ListWorkspaces`:

```json
{
  "Effect": "Allow",
  "Action": [
    "aws-external-anthropic:ListWorkspaces",
    "aws-external-anthropic:CallWithBearerToken",
    "sts:TagGetWebIdentityToken"
  ],
  "Resource": "*"
}
```